Missing chat history and missing uploaded skills were the symptoms that some Windows users saw in the Claude add-in after Microsoft 365 was updated in September and October 2026. Anthropic said that it was working together with Microsoft on a solution. The warning was posted for users of Claude for Word, the add-in that brings Claude into Microsoft Word, and it named Windows as the platform involved.